A computer science student is building a Zoom chat helper for her robotics club and is unsure which packages to install or how to arrange the files.

The chatbot setup guide in the Zoom plugin, a partner-built Claude plugin in the anthropics/knowledge-work-plugins repository, starts its Node.js project with these commands:

```bash
mkdir my-zoom-chatbot
cd my-zoom-chatbot
npm init -y
npm install express dotenv node-fetch
```

The finished project has this layout:

```
my-zoom-chatbot/
├── .env
├── .env.example
├── package.json
├── server.js
├── routes/
│   └── webhook.js
└── utils/
    ├── auth.js
    ├── chatbot.js
    └── validation.js
```

Each utility file has its own job. `utils/auth.js` obtains the access token, `utils/chatbot.js` sends messages, and `utils/validation.js` checks webhook signatures, cleans message text and validates addresses. The handler for incoming Zoom events goes in `routes/webhook.js`, so she can place new code according to what it does.